**Q: Since enabling auto-resume along with `fallbacks`, my chat UI sometimes shows the start of a reply twice. How do I fix that?**

This happens because, with `betaAutoResumeMiddleware` on in the Anthropic TypeScript SDK, a fallback model starts the text again instead of continuing it. Text that arrived before the `fallback` block can therefore be repeated after it.

Fix it in your display. When the `fallback` block arrives, clear the reply's displayed text since the last tool result. The stream's `text` event does not include that block, so listen for `contentBlock` as well, using `.on('contentBlock', …)`. Leave the conversation itself alone and send the history back unchanged.